**Q: My iPhone app only opens a Zoom join link that I get from the REST API. Is the Zoom plugin's iOS Meeting SDK runbook what I should be following?**

That case is what its first check screens out. The Meeting SDK iOS 5-Minute Preflight Runbook in the partner-built Zoom plugin for Claude begins with the integration surface: confirm that the app is a Meeting SDK embed path for iOS, not one that uses only a REST `join_url`. An app that relies solely on the join link fails that check. The same step notes that wrapper platforms, namely Web, React Native and Electron, require extra runtime and bridge checks.